A designer sends a screenshot through a browser test chat to a Claude Code session and wonders where the image ended up on disk, and how a file sent back to her reaches the page. The fakechat plugin handles the two directions with two folders.

Inbound images and files, the ones she sends from the browser, are saved here:

```
~/.claude/channels/fakechat/inbox/
```

The path of the saved file is included in the notification, so the message about her upload also says where the screenshot is stored. Outbound files travel the other way: fakechat copies them to `outbox/` and serves them over HTTP. Those are the files attached through the `files` input of the `reply` tool, and each appears in the browser as `[filename]` under the message text.